Luis, a bioinformatician, tried splitting his analysis into a to-do list before bringing it to Claude. His items read "deal with the data" and "do results," and he could not say where one ended or what the next one needed.

AI Fluency for Scientists (beta), a Claude Academy course, gives each step of a workflow three parts: inputs (what the step starts from), a process (what is done) and outputs (what it produces). A good step does one thing and can be checked on its own, and the output of one step is exactly the input a later step needs.

In the course's example, "Clean the data" takes raw measurements and produces a clean table, and "Run the statistics" takes that clean table as its input. Luis can rewrite his list the same way.